Two toolsets pointing at the same Model Context Protocol (MCP) server are one too many for the Claude Messages API's beta MCP connector, and zero is one too few: every server in `mcp_servers` needs exactly one MCPToolset, the `mcp_toolset` entry in `tools`. The check also runs the other way, so a toolset whose `mcp_server_name` matches no defined server is invalid. A request that connects three servers therefore carries three toolsets, each naming a different server. The API enforces both requirements as validation rules.